A developer has a Rust recipe organizer that started with a plain `cargo add anthropic`. Now Claude's answers should land directly in Rust structs, and the functions Claude can call should be described by structs too. The question is which dependencies to add.

In the Anthropic Rust SDK, which is in beta, both typed tools and structured outputs are set up with one command:

```bash
cargo add anthropic schemars serde --features anthropic/schemars,serde/derive
```

It adds three crates: `anthropic`, `schemars` and `serde`. The `anthropic/schemars` part turns on the SDK's `schemars` Cargo feature, which `client.messages().parse()` uses for structured outputs, meaning JSON replies that match a Rust type. The `serde/derive` part enables serde's `derive` feature. The recipe structs then carry `#[derive(serde::Deserialize, schemars::JsonSchema)]`, and `schemars` derives a JSON schema from each type and its doc comments.